One step switches Claude on in a Slack channel that an organization has approved, whether or not the channel has been set up before. A channel that already carries its own Claude Tag settings loses none of them along the way. The step is to set up the channel with `enabled` equal to `true`; in C# and Go the name is `Enabled`. It belongs to the Claude Tag API, a beta that only Claude Enterprise organizations can use.